Priya manages customer relationships for a subscription coffee brand. She needs to group customers for an upcoming offer, check whether a similar group already exists, and keep a partner's lists in step with her own. Her team works in Eulerian.

The Eulerian Marketing Platform MCP handles this under its Audiences features. It connects Claude directly to a Eulerian Technologies account, and according to its Claude marketplace listing, Claude can build, search and manage audience segments and external segments. Claude can also configure the audience engine, run saved queries, sync partner segments, and manage server-side user data workflows. Priya can ask in plain English for a search of existing segments, have a new segment built if none fits, and request a sync of partner segments.